**`deployments.update` covers one route only**

`deployments.update` authorizes `POST /v1/deployments/{deployment_id}` on Claude Models on Google Cloud (Anthropic managed) and nothing beyond it. Pausing is guarded by `deployments.pause` on `POST /v1/deployments/{deployment_id}/pause`. Unpausing is guarded by a further IAM permission, `deployments.unpause`, on `POST /v1/deployments/{deployment_id}/unpause`. The predefined roles `roles/claude.user` and `roles/claude.admin` each bundle all three permissions, and `roles/claude.viewer` has none of them.